A graduate student in linguistics has found one useful collection of examples on Kaggle, and his advisor keeps another in a spreadsheet. He wants to bring each one in, get it ready for training and see how good the result is.

The Adaption plugin for Claude, listed in the Claude marketplace, covers those three steps. It imports datasets from Hugging Face, Kaggle or Google Sheets, so both the Kaggle collection and a spreadsheet kept in Google Sheets qualify. It then adapts them with Adaption's processing pipeline and lets him review quality evaluations.

He works in conversation with Claude. The listing's example request is "Import this Hugging Face dataset and adapt it for fine-tuning", and he can word a similar one for Kaggle. Adaptation spends credits, and it supports an estimate mode, so Claude can show the cost before anything launches.